Claude Code cloud sessions run their shell commands and file edits in Anthropic-managed virtual machines by default. An organization can instead route sessions to a self-hosted environment, in which case they run on infrastructure the organization controls. Self-hosting does not keep everything on the organization's machines, because some data still goes to Anthropic.